**`net.mptcp.enabled = 0`**

`net.mptcp.enabled = 0` is the sysctl setting that turns off Multipath TCP. Apply it on a Linux VM that runs a Claude Code self-hosted runner under the egress rule for the self-hosted Agent Proxy (public beta), where the egress rule is the outbound network rule that limits the runner to the proxy. Write it to a sysctl file on the VM:

```bash
echo 'net.mptcp.enabled = 0' | sudo tee /etc/sysctl.d/99-claude-runner-egress.conf
```

Either put it in the VM image or reboot before you start the runner.